**We haven't moved off the Claude 4 generation yet. Do we have to upgrade to a 5-series model before trying Managed Agents dreams?**

Not if you use one of three models. Claude Opus 4.8 (`claude-opus-4-8`), Claude Opus 4.7 (`claude-opus-4-7`) and Claude Sonnet 4.6 (`claude-sonnet-4-6`) are the 4-series models listed as supported for dreams, the research preview jobs on the Claude API that rebuild a memory store from past sessions. No other 4-series model appears on the list, and the only Haiku there is Claude Haiku 5.5. A Python example with Claude Opus 4.8:

```python
dream = client.beta.dreams.create(
    inputs=[
        {"type": "memory_store", "memory_store_id": store_id},
        {"type": "sessions", "session_ids": [session_a, session_b]},
    ],
    model="claude-opus-4-8",
)
```